**The pre-sweep sanity check for tau2-bench**

The pre-sweep sanity check in Anthropic's eval-audit-and-sweep skill ("Picking the Right Model" workshop) runs 2-3 tau2-bench tasks with the knobs on versus off. The knobs are extended thinking and effort, which the skill injects by patching `src/tau2/agent/llm_agent.py` to read the environment variables `TAU2_AGENT_THINKING` and `TAU2_AGENT_EFFORT`. The check confirms that this patch is actually plumbed through. Its quickest signal is the cost displayed in the terminal's `Agent Performance Metrics` panel.